The Perplexity Computer plugin gives a Claude user a view of the Perplexity thread in which a handed-off Claude dashboard is rebuilt. From Claude, the user can read the thread's status and its messages. The user can also see the files that Perplexity Computer produced and get download links for those files.